`/add-provider` is one of two slash commands in the Pixeltable plugin listed in the Claude marketplace. It walks the user through wiring up any supported AI provider, for example OpenAI or Anthropic, as a computed column in the user's Pixeltable tables. The command is entered as follows:

```
/add-provider
```

The plugin covers integrations with 25+ AI providers.